**If I leave `enableAllProjectMcpServers` off, Claude Code will always ask before it connects a project MCP server, right?**

Not in every kind of session. `enableAllProjectMcpServers` is the Claude Code setting that approves all servers in a project's `.mcp.json` files when it is `true`. When it is `false`, or unset as it is by default, interactive terminal sessions ask you to approve each pending server. Some other sessions connect such a server without asking, so an unset or `false` value doesn't guarantee a prompt.

To reject a specific server, name it in `disabledMcpjsonServers`. Any session that loads the settings file containing that entry skips the server:

```json
{
  "disabledMcpjsonServers": ["filesystem"]
}
```